An administrator has just switched the default Claude model back on for the company's Google Cloud project. Ravi restarts Claude Code two minutes after his previous launch, and the model still isn't picked up.

Claude Code on Google Cloud's Agent Platform (formerly Vertex AI) checks at startup whether the project can use the models it plans to run. When a check finds a model the project can't invoke, Claude Code can keep that refusal in memory on the same machine for up to a day. For a current default model that has been re-enabled, Ravi needs to launch Claude Code at least ten minutes after the last check, and the model becomes usable again.

If he would rather Claude Code never remembered refusals, he can set this variable before launching:

```bash
export CLAUDE_CODE_SKIP_MODEL_ACCESS_MEMORY=1
```